Yusuf, a student writing a library-catalog chatbot in Rust, tries to pass a tool's response to Claude as one string, and it doesn't fit. What the MCP server returned is a collection of pieces, not a single value.

In the Model Context Protocol, a tool result's `content` is a list of blocks, and the blocks can be of different types. The Rust client in the "Build an MCP client" tutorial (docs version 2026-07-28) forwards only the text blocks to Claude and joins them with newlines:

```rust
let mut payload = tool_result
    .content
    .iter()
    .filter_map(|block| block.as_text().map(|text| text.text.as_str()))
    .collect::<Vec<_>>()
    .join("\n");
```

`as_text()` inside `filter_map` keeps the text blocks and leaves the other types out. The joined `payload` becomes the `content` of the `tool_result` block that Claude receives.